Two founders run a river cleanup nonprofit with no other staff, and one of them writes the code for their volunteer sign-up site. They want to know whether a group of two can get a discounted AI plan, and whether such a plan is a cut-down version.

Anthropic addressed both points in the year before October 26, 2026, as part of Claude for Nonprofits. It lowered the minimum for the Claude Team plan to organizations with as few as two people, so the founders meet the size requirement. It expanded its nonprofit plans to the same models as its standard Team and Enterprise plans. And it included Claude Code in nonprofit plans at no additional cost, which matters to the founder who maintains the site. Anthropic described these changes as the outcome of a year spent working directly with nonprofits.